A junior associate, wanting a tidier grid, asks whether each answer could carry a score such as a percentage of certainty, whether long quotes could be trimmed, and whether the two extra tabs at the end could be dropped.

The tabular-review skill in the corporate-legal plugin of Anthropic's claude-for-legal repository says no to all of it. Its Google Sheets spec follows the same "what not to do" list as its Excel spec: no confidence percentages, no truncated quotes, and no merged cells in the data region. It also requires always writing two sheets, `_schema` and `_summary`. The first holds the column definitions from `.review-schema.yaml`, and the second holds counts, flagged columns and a verification reminder. Cells are instead marked by state, such as `unclear` or `needs_review`, and quotes stay whole.